# Decision Guide: Does the Latch MCP Fit a Bioinformatics Task?

The Latch MCP is the connection between Latch and Claude that is offered through the LatchBio listing in the Claude marketplace. The questions below compare a task with what that listing states.

**What language is the pipeline written in?** LatchBio names two, Nextflow and Python. According to the listing, pipelines in either language can be run through the Latch MCP, and it describes those bioinformatics pipelines as serverless.

**Where should the work happen?** The listing's claim is that these pipelines run "without leaving Claude." That matches a user who wants to stay in Claude while running a pipeline.

**Does the task involve looking through data?** Browsing data is one of three activities that the listing says the Latch MCP allows. Among its nine tools, two have files in their names: `list_files` and `get_file`.

**Does the task involve starting a workflow?** Starting bioinformatics workflows is the second stated activity. Three tool names refer to workflows: `list_workflows`, `get_workflow_schema` and `launch_workflow`.

**Does someone need to follow a run?** Monitoring workflow executions is the third stated activity. The tools `list_executions` and `get_execution` refer to executions, and `get_task_logs` refers to task logs.

**Are workspaces involved?** The ninth tool, and the last one in the list, is `list_workspaces`.

As an example, consider a researcher with a Nextflow pipeline who wants to look through data, start a workflow and check on its execution from Claude. Nextflow is one of the two named languages, and those three steps are the three activities that the LatchBio listing describes.